# Design note: a console view for a Claude Managed Agents coding task

**Purpose.** A small Python program submits a coding task to Claude Managed Agents (beta) through the Anthropic SDK and shows progress in a terminal. The session, a running agent instance in an environment, already exists as `session`.

**Tools.** The agent must write files and execute them. The tool type `agent_toolset_20260401` covers both needs, because it enables the prebuilt tools: bash, file operations, web search and more.

**Network.** The environment, which defines the agent's sandbox, uses `{"type": "limited", "allow_package_managers": True}` as its `networking` value. That flag opens public package registries and code hosts to code executing in the sandbox.

**Input.** The task is one `user.message` event, sent after the event stream has been opened. Its text sits in a block inside `content`:

```python
client.beta.sessions.events.send(
    session.id,
    events=[{
        "type": "user.message",
        "content": [{
            "type": "text",
            "text": "Create a Python script that generates the first 20 Fibonacci numbers and saves them to fibonacci.txt",
        }],
    }],
)
```

**Output.** The view branches on `event.type` for each streamed event.

| `event.type` | Data read | Action |
| --- | --- | --- |
| `agent.message` | blocks in `event.content` | Print `block.text` when `block.type` is `"text"` |
| `agent.tool_use` | `event.name` | Print a line naming the tool |
| `session.status_idle` | none | Print a closing line and break out of the loop |

**Expected display.** With `claude-opus-5-6` as the agent's model, the run writes the script, executes it in the sandbox and checks the output file. The terminal looks similar to this:

```text
I'll create a Python script that generates the first 20 Fibonacci numbers and saves them to a file.
[Using tool: write]
[Using tool: bash]
The script ran successfully. Let me verify the output file.
[Using tool: bash]
fibonacci.txt contains the first 20 Fibonacci numbers (0 through 4181).

Agent finished.
```